The organization's **Content capture** checkboxes and the device's `otlpContentCapture` key combine when a Cowork session follows both. If both are set, OpenTelemetry events carry only the content that both include; if one is set, events carry what it includes. For example, an admin selects **User prompts** and **Tool inputs** while a device's key lists only `toolDetails`. Cowork sessions running on that device then carry tool inputs and no prompt text. Monitoring is a Team and Enterprise feature.